**"There's an issue with the selected model" and values saved before v2.1.200**

Before v2.1.200, "There's an issue with the selected model" was what Claude Code reported after a switch to an unrecognized model string: it saved the string, and the next request failed. Later versions check the string and refuse the switch with the "is not a recognized model id" error. That check doesn't repair a model value saved before v2.1.200. If a stale value keeps coming back, remove it from the locations where the model is set.